**`subagents.predefined_agents` in a Python `create` call**

`subagents.predefined_agents`, passed inside the `multiagent` argument of `client.beta.agents.create` in the Python SDK, names the agents that a Claude Managed Agents (beta) agent can delegate to. Here `reviewer_agent` and `test_writer_agent` were created earlier:

```python
lead_agent = client.beta.agents.create(
    name="Engineering Lead",
    model="claude-opus-5-6",
    system="You coordinate engineering work. Delegate code review to the reviewer agent and test writing to the test agent.",
    tools=[
        {"type": "agent_toolset_20260401"},
    ],
    multiagent={
        "type": "multiagent_20261001",
        "subagents": {
            "type": "enabled",
            "predefined_agents": [
                {"type": "agent", "id": reviewer_agent.id},
                {"type": "agent", "id": test_writer_agent.id},
            ],
        },
    },
)
```

Inline (unsaved) agents and dynamic workflows remain usable, since this type enables both unless you turn them off. Amazon Bedrock doesn't offer the type.